Mei is a student working through the Claude Academy course on building an MCP server. She wants to adapt the room-booking example, written for version 2 of the MCP Python SDK, but two names in this snippet puzzle her:

```python
try:
    rooms = await api.get("/rooms")  # call the booking API
except httpx2.RequestError:  # no response arrived
    raise ToolError(
        "The booking API isn't responding. "
        "Tell the staff member to try again later."
    )
```

The name `api` stands for the tool's connection to the booking API, the service that holds the company's rooms. The name `httpx2` is the library that supplies that connection. The example catches `httpx2.RequestError` to handle the case in which the booking API sent nothing back. The code sits inside the `find_available_rooms` tool, and raising `ToolError` gives Claude a readable explanation where the library's own exception would have given none.